An unfinished multipart upload lasts 7 days in an Enterprise Frontier Safeguards (EFS) bucket before `anthropic-abort-incomplete-multipart` aborts it. Reports in `inventory/` go after 14 days through `anthropic-inventory-report-expiry`, and `safeguards-data/inventory/` has a matching rule. Noncurrent versions in `slab/` and `media/`, and in the same folders under `safeguards-data/`, last 3 days, while `anthropic-expire-delete-markers` clears expired delete markers. Removing one of the required S3 lifecycle rules, or adding an expiry rule of your own, makes "Test setup" or a later check fail.